The Files API combined with the code execution tool lets a developer delegate complex computational tasks to Claude through the Anthropic API. Claude acts as a coding assistant that can actually execute Python and iterate on its solutions. The developer, meanwhile, keeps control over the inputs and outputs, which pass through the Files API as uploads and downloads.